**Can an org-level policy block me from taking a workspace off our own bucket, or do workspace settings always win?**

The policy can block it. Consider the Admin API request that detaches a customer-owned S3 bucket from a workspace on Enterprise Frontier Safeguards (EFS, in beta): it sets `inference_data_privacy.safeguards_storage` to type `internal` and `inference_data_privacy.human_review` to type `enabled`. For a workspace that keeps Sealed Safety Data, Anthropic refuses that request with `workspace_policy_violation` in either of two cases:

- Your organization's policy requires customer-owned storage.
- Your organization's policy requires Anthropic Human Review to be off.

The fix is a matter of order. Change the organization's policy first, then send the detach request.